**Q: I know Reciprocal Rank Fusion goes by rank, but what's the actual math, and what is that constant I keep seeing in it?**

The formula for merging search results in a hybrid RAG pipeline with Reciprocal Rank Fusion (RRF) is:

```
RRF_score(d) = Σ(1 / (k + rank_i(d)))
```

Here `d` is a document or text chunk, and `rank_i(d)` is its rank in the i-th search result, such as the vector search list or the BM25 list. The constant is `k`, typically 60. For each list, you add `k` to the chunk's rank and take the reciprocal, then sum those values across the lists. A higher RRF score means a more relevant chunk, so you sort from highest to lowest. Claude Academy's course on Claude with Google Cloud's Vertex AI uses this formula in its multi-index pipeline.